An executive assistant finds that Claude can read her Microsoft 365 content but cannot change any of it, so she makes every edit herself. In Claude for Government, the Microsoft 365 connector is read-only unless an administrator selects write permissions under **Access** on the **Microsoft 365** card. Her request belongs with that administrator.

The administrator should not expect the tool-by-tool switches that **Tool policy** offers for connectors an administrator adds. Apart from **Optional tools**, the **Microsoft 365** card has no per-tool setting, so the write permissions under **Access** are what decide whether the connector can do more than read.

By default, Claude for Government prompts the user for connector actions. In Claude Desktop 20.3155.0 or later, some read-only tools, such as those of the Microsoft 365 connector, are excepted from that prompt.